# Choosing the right display setting in Claude Code

Three display complaints in the Claude Code CLI call for three different settings.

| What you see | What to use |
| :- | :- |
| Flicker, or the scroll position jumps while Claude works | Fullscreen rendering mode |
| Flicker only, in a terminal whose synchronized output support isn't auto-detected | `CLAUDE_CODE_FORCE_SYNC_OUTPUT=1` |
| Prose lines span the full width of a wide window | `maxProseWidth` |

**Fullscreen rendering** addresses both flicker and jumping. It changes how you scroll: the mouse or PageUp moves through the conversation inside Claude Code, replacing the terminal's native scrollback. One way to turn it on is the `CLAUDE_CODE_NO_FLICKER` environment variable, set before Claude Code starts.

```bash
CLAUDE_CODE_NO_FLICKER=1 claude
```

```powershell
$env:CLAUDE_CODE_NO_FLICKER = "1"; claude
```

The first form is for Bash and Zsh, the second for PowerShell. In `~/.claude/settings.json`, the equivalent is `{"env": {"CLAUDE_CODE_NO_FLICKER": "1"}}`. This option doesn't apply in screen reader mode, where output is plain scrolling text except in attached background sessions.

**Forced synchronized output** suits a smaller case. The terminal must support synchronized output without Claude Code detecting it, as with Emacs `eat`, and flicker must be the sole problem. The renderer stays the same.

**`maxProseWidth`** concerns line length. Set it in your Claude Code settings, and the prose in Claude's responses wraps at a set number of columns rather than at the window edge.